`oauth_scope: org:admin` is the federation rule setting that lets an automated workload such as CI reach Anthropic's Admin API with no interactive login. The rule has to target a service account whose `organization_role` is `admin`, and this one rule must be created by a human in the Claude Console. Once the federation environment variables point at it, an SDK client constructed with no arguments, or the `ant` CLI, performs the token exchange by itself and refreshes the token before it expires.